**Q: I'm slimming down our Claude Code self-hosted runner image, and none of our repos use Python. Can I drop `python3`?**

Keep it if the image serves Claude Tag sessions. Anthropic's control plane supplies hooks to those sessions, and the hooks run `python3`. One of them is the hook that has Claude post its reply in Slack. The requirement comes from those hooks, so it holds whatever languages your repositories use.

Install `python3` and leave it on `PATH` in any such image. On a Debian base, include it in the `apt-get install` package list, as the minimal runner Dockerfile does. Serving Claude Tag sessions also needs Claude Code v2.1.229 or later. Self-hosted environments are in public beta on Team and Enterprise plans.